Faced with two empty fields, the developer of a sports league's fixture assistant is about to paste a full URL into the first one. He is attaching the league's private MCP server to a Claude Managed Agents agent in the Claude Console, through an MCP tunnel (research preview on Claude Platform).

Each field takes one piece of the address. **Subdomain** is the subdomain that the `routes` map of his proxy sends to the MCP server, such as `wiki`. **Path** is the path that the MCP server expects, such as `mcp`.

The **Resolves to** line lets him check the result. It should show both pieces under the tunnel domain, so `wiki` and `mcp` produce this:

```
https://wiki.abcd1234.tunnel.anthropic.com/mcp
```

His own tunnel's assigned domain appears in place of `abcd1234.tunnel.anthropic.com`.